**Q: In Claude, my approval menu for one connector tool shows only "Needs approval" and "Blocked," and another tool is grayed out. My company is on Enterprise with custom roles. Why can't I pick "Always allow"?**

Your menu is limited by your effective ceiling, which is the stricter of your roles' most permissive grant and the organization-wide tool policy. The full per-tool menu offers "Always allow," "Needs approval," and "Blocked," plus "Always ask" if that option is available. A ceiling of "Always ask" removes both "Always allow" and "Always ask," which leaves exactly the two choices you see. A ceiling of "Blocked" grays the tool out, which explains the second tool. You can't raise the ceiling from your own settings; it changes when the role grant or the organization policy changes.